**Which eval tasks the 2026-10-08 example run covered**

The example run of the support-desk example in Anthropic's `anthropics/single-agent-loop-kit`, made on 2026-10-08, is scored on twelve eval tasks, t01 to t12. Those twelve were the whole eval at the time. The eval in `evals/golden.jsonl` has since grown to nineteen end-to-end tasks. Tasks t13 to t19 were added after the run and played no part in it, so the recorded results say nothing about them.